`medium` is the Claude API default for the effort parameter on three models, and all three have adaptive thinking, the mode where effort steers how much the model chooses to think. They differ in one label. Thinking is "Adaptive (always on)" for Claude Sonnet 5.6 and Claude Opus 5.6. The model whose thinking is simply "Adaptive," without the always-on marking, is Claude Haiku 5.5.